**Why an API-created RBAC Group reads `"direct"`**

The value `"direct"` in an RBAC Group's `source_type` field is what a Claude Enterprise organization sees on a group it created through the Claude API. The other possible value, `"scim"`, marks groups provisioned by the identity provider and is not given to API-created groups. The call that creates these `"direct"` groups is Create RBAC Group, `POST /v1/organizations/rbac_groups`, available to Claude Enterprise organizations only.